The business check in Anthropic's Verification Portal is a point where a government agency should pause. If the portal asks the agency for one while it applies from a software vendor's link, for zero data retention or Enterprise Frontier Safeguards (in beta) on its Claude requests through that vendor, the agency should ask its Anthropic account team or contact Anthropic support before it starts the check.